Upgrading a conversation keeps its reasoning, and downgrading it doesn't, for the pair Claude Opus 5 and Claude Fable 5.2. A session begun on `claude-opus-5` continues on `claude-fable-5-2` with earlier thinking intact. A session sent the other way gets a successful response, with no charge for the newer model's thinking blocks, but Claude Opus 5 never receives them. The API drops them because Claude Opus 5 can't read thinking blocks from Claude Fable 5.2.